**The desktop app ignores a rule that the policy script prints**

Hamish added `sshHostAllowlist` to the output of the program that computes his team's Claude Code policy. The program's other rules apply in Claude Code, but Claude Desktop behaves as though that key had never been set.

The program is a `policyHelper`, an executable named in managed settings that Claude Code runs at startup. Claude Desktop reads the keys that only it uses, such as `sshHostAllowlist` and `disableDesktopLocalSessions`, without running the helper. A key of this kind that only the helper emits is therefore treated as unset.

The fix is to move those keys out of the helper's output and write them statically. Hamish sets them in the MDM policy or managed settings file that names the helper, next to the `policyHelper` entry, where Claude Desktop reads them directly.